After every save, an orchestra's back-office app makes a second request just to redraw the budget labels on a claude.ai project. The developer wonders whether that extra call is needed.

It isn't. These labels are project tags, and updating them through the Admin API (in beta for eligible Claude Enterprise organizations) returns all of the project's tags after the change, including ones the request didn't name. The object has the type `project_tags`:

```json
{
  "type": "project_tags",
  "claude_project_id": "claude_proj_01KGp4eZNug9ri4kE35RSppq",
  "tags": {
    "cost_code": "CC-4410",
    "team": "research"
  }
}
```

The app can redraw straight from the update's result. In the Python SDK:

```python
client = anthropic.Anthropic()

project_tags = client.beta.organization.apps.projects.tags.update(
    "claude_proj_01KGp4eZNug9ri4kE35RSppq",
    tags={"cost_code": "CC-4410"},
)

for key, value in project_tags.tags.items():
    print(f"{key}: {value}")
```

If the project already had `team` set to `research`, that line prints too.